**Q: Where does `/legal-clinic:build-guide` save its result?**

The `build-guide` skill, part of the legal-clinic plugin in Anthropic's claude-for-legal repository, writes the supervising attorney's practice-area guide to this path:

```
~/.claude/plugins/config/claude-for-legal/legal-clinic/guides/<practice-area>.md
```

If the `guides/` directory doesn't exist yet, the skill creates it. That markdown file is the skill's output. The conversation with the supervisor serves as the interview that gathers the content, and the written guide is the artifact that results from it. The guide configures how the plugin's student-facing skills behave for the practice area named in the filename.